**The Lovable plugin for Claude: what it contains**

Lovable is an AI-powered app builder. The Lovable plugin, which appears in the Claude plugin marketplace on claude.com, connects to that builder so that a user can build full-stack Lovable apps, iterate on them, deploy them and manage them without leaving Claude Code.

The connection rests on the official Lovable MCP server, which comes bundled with the plugin. An MCP server is the component that exposes a service's tools for Claude to call. Lovable's server is remote and uses OAuth 2.1, an authorization protocol, so the user has no API keys to configure.

Alongside the server, the plugin includes 13 skills. Its marketplace listing describes their range as follows:

- launch pages
- a CRM filled with lookalike customers
- research and hiring trackers
- plain-language answers drawn from an app's live database
- a workspace security review
- root-cause fixes shipped live
- turning an idea, a spreadsheet or a Claude Design into a working app

According to the listing, every one of these skills asks before spending credits and before publishing.

The plugin also has three main commands, `/lovable:build`, `/lovable:iterate` and `/lovable:db`, but they do not mark the limit of what it can reach. The full Lovable MCP toolset is available as well. That toolset includes project inspection, edit history, analytics and file uploads, together with external integrations for Linear, Notion and Slack.